A technical writer watches a sandboxed command print the contents listing of his Windows home folder and worries that it can open the notes file he left there.

Seeing names is expected in Anthropic Sandbox Runtime (Windows alpha) once the profile read grant is applied. The profile directory itself, and each directory on the way to a listed or excluded path, can be listed and passed through. Examples are `AppData`, `AppData\Roaming`, `AppData\Local` and `AppData\Local\Microsoft`. A command can therefore walk through `AppData\Roaming` to reach a granted folder like `%APPDATA%\npm`.

The other files in those directories are not readable. His notes file appears by name, but the grant does not open its contents. In the profile directory itself, the only readable files are `.npmrc` and `.gitconfig`.